Migrating Claude Code from Claude Console (API) to Claude Enterprise takes two actions. The organization provisions a Claude Enterprise account for each user, and each developer who is authenticated against the Console organization re-authenticates against the Claude Enterprise organization by switching login method. Individual users do not migrate their CLI session history, because CLI sessions are stored locally. To switch, a developer runs `claude`, then `/login`. Leftover Console credentials such as an `ANTHROPIC_API_KEY` environment variable should be removed first, because they silently take precedence over the new login.